**Q: Was Accenture's pledge the biggest of the Claude certification commitments from Global Premier partners?**

A: Yes. According to Anthropic's July 23, 2026 announcement, Global Premier partners, the top tier of the Claude Partner Network, were certifying people in the largest cohorts, and Accenture's figure led the list at 50,000 professionals across foundational, technical and specialized tracks. PwC followed with 30,000. Capgemini, DXC and UST were listed at 20,000 each, and Deloitte and KPMG at 15,000 each. Cognizant was to certify 10,000 developers and engineers, while Infosys and TCS each committed to 10,000. These numbers were commitments and plans as of that date, not completed certifications.